A product manager for a clinic-scheduling app writes a ticket that says only "make rebooking easier." A coding agent picks it up, and what comes back is not what she or the developer had in mind. She wonders how anyone gets the important choices settled before code exists.

CodeRabbit faced this mismatch between developer intent and agent output, and it built an orchestration layer on Claude to address it. The layer moves the hard decisions upstream, to a point before coding agents start executing. It does so by turning vague requirements into structured, reviewable plans. The reasoning comes from CodeRabbit's code reviews, where most issues in AI-generated code traced back to a gap between what the developer meant and what the agent built. David Loker, CodeRabbit's VP of AI, explains the system in the on-demand webinar "Plan First, Ship Faster: How CodeRabbit Built Agent Orchestration on Claude."